**Use cases in Zoom's AI Services and Scribe blog posts**

Zoom's blog posts `introducing-zoom-ai-services` and `voice-insights-modernize-customer-support-with-scribe` reinforce what the Zoom plugin's Scribe samples validation calls the highest-value downstream use cases for Zoom Scribe. The reference, part of a partner-built Claude plugin, lists five: post-call summaries, ticket enrichment, compliance/audit logging, searchable archives and customer-support QA workflows.